**Finding out which tabs are open in Claude's browser toolset**

Seeing every open browser tab, together with each tab's tab_id, title and URL, takes a single tool in the Claude Messages API's browser toolset. The listing covers all open tabs, including ones other than the active tab. The tool that produces it is called `list_tabs`. Its input is typed as `BrowserListTabsInput`, and a call to it appears as a `BrowserListTabsToolUseBlock`.